**One command, after three prerequisites**

A single `docker run` command is enough to launch a container in which Claude's requests for computer actions get executed, provided some preparation is done. The machine needs a Docker runtime of any kind (orbstack.dev is one option) and a locally configured AWS profile, whose name appears in the AWS credentials file and is usually "default". The remaining piece comes from the Anthropic quickstarts repository: the computer use reference implementation. This is the setup given in the Claude Academy course "Claude with Amazon Bedrock".